**Approving an automated configuration search before paying for it**

A developer who wants effort, model and prompt edits tested automatically against an evaluation set, with a say before any money goes out, can use the Claude API skill's `hillclimb` command. Nothing is spent until four questions have been asked, a plan has been shown and approval has been given. In Anthropic's first search on tau2-bench retail, the fourth question opened by sizing the work: `One pass over the full set is 114 cases x 1 rep on claude-opus-5, roughly 22 minutes.`